A subagent that consists of a prompt holding procedure or domain knowledge, plus a few API calls, and whose work needs no separate context, is turned into part of the main agent under Anthropic's single-agent-loop-kit. It ends up there as tools, as a skill, or as both. The kit's audit has five possible verdicts, four of which are `main`, `merge:<other>`, `as-tool` and `keep`. The fifth is the default and covers this case: `fold`.